In some organizations, the **Model** picker in Claude Tag admin settings shows only allowed models while Slack shows more. The direct message model selector and requests to switch both draw on the organization's full Claude Tag model list, and a session starts on whatever the channel, workspace, or organization **Model** setting names, unchecked. This is how Claude Tag behaves on the Team plan, and in the Enterprise organizations where it doesn't apply the `availableModels` allowlist from Claude Code server-managed settings.